Nothing has been coded yet, and the backend developer of a fitness-coaching app is drafting a ticket titled "use our own encryption key with Claude." He wants to list whatever has to be in place for the whole organization first, so the work doesn't stall midway.

On Claude Platform, the feature is a customer-managed encryption key (CMEK), added through the Admin API. Three organization-level conditions must hold before the key is added:

- CMEK is turned on for the organization.
- The Compliance API is on.
- Anthropic has approved the organization for Access Transparency.

The last item depends on Anthropic's approval, so his ticket should track it separately from the script. Once all three hold, the Admin API calls create, validate, and attach the key. Organizations on Claude Enterprise, Claude Platform on AWS, or Claude Models on Google Cloud (Anthropic managed) follow their own CMEK setup steps.